`ThinkingConfigEnabled` carries a fixed thinking budget in the Anthropic C# SDK, and newer Claude models no longer take it. Fable / Mythos 5/5.1/5.2, Opus 4.7+ and Sonnet 5+ have removed the budget mode and return a 400 if it is sent. Opus 4.6 and Sonnet 4.6 have deprecated it. On every one of these models, adaptive thinking takes its place.

```csharp
// 400 on Fable / Mythos 5/5.1/5.2, Opus 4.7+, Sonnet 5+
Thinking = new ThinkingConfigEnabled { BudgetTokens = 4096 },

// Replacement, with summarized thinking text requested
Thinking = new ThinkingConfigAdaptive { Display = Display.Summarized },
```